`period_to_date_spend` is a field of the spend summary in the Claude API (beta) that gives a member's spend so far in the current period. It is a non-negative decimal string in the minor unit of `currency`, which is cents for USD. Metered usage is not rounded to whole cents, so the value may have up to three decimal places, as in `"12050.5"`. When the spend reading is temporarily unavailable, the field reads `"0"`.